**Q: I'm running a product launch and the threads are multiplying faster than I can follow. Can Claude help keep it all straight?**

This is coordination work, one of the shapes a standing responsibility can take in Claude Tag. A standing responsibility is an ongoing job in a channel that Claude pursues on its own over days or weeks instead of waiting to be asked. For a launch or an event spread over many threads, Claude follows where decisions land and keeps the trackers up to date. As dates get close it reminds the owners, and when something has slipped it flags that. Document your process and give it to Claude with automatic replies on to begin.